**Q: What shapes the content of Sections 8-11 when Anthropic's clinical-trial-protocol skill writes them? I'm worried about getting boilerplate.**

The skill, from the life-sciences repository, tells Claude to follow the selected protocol template for structure and regulatory requirements while adapting the content to the specific intervention and indication. Four inputs supply the data: the sample size calculation results in `waypoints/02_sample_size_calculation.json` (or the enrollment target from similar trials if the calculation was not performed), the intervention metadata, the Phase 1 clinical research summary, and the existing protocol draft. The skill also sets two quality principles for the writing, "comprehensive over brief" and "specific over generic", and the second one speaks to your concern about boilerplate.